`.github/pull_request_template.md` is the pull request template of anthropics/claude-code-playground, the GitHub repository where the Anthropic DevRel team shares Claude Code setups, skills and demos. It has three headings. Summary asks for "What this adds or changes, in a sentence or two." Directory asks which directory the entry lives in and gives `claude-code/hooks/<name>/` as its example. Pre-flight is a list of checkboxes, and it points to `_template/PREFLIGHT.md` for the full checklist.

```markdown
## Summary

## Directory

## Pre-flight
```